# Code review: a worker built on `client.beta.environments.work`

This review covers TypeScript code that uses the beta `client.beta.environments.work` methods of the Anthropic TypeScript SDK. These methods handle work items belonging to an environment, typed `BetaSelfHostedWork`. In the snippets, `params` stands for each method's parameter object and `handle` is the author's own function.

```ts
const work = await client.beta.environments.work.poll(environmentID, { ...params });
handle(work);
await client.beta.environments.work.ack(environmentID, { ...params });
await client.beta.environments.work.heartbeat(environmentID, { ...params });
```

**Line 2 ignores a possible null.** `poll` calls GET /v1/environments/{environment_id}/work/poll and is typed `BetaSelfHostedWork | null`. Guard the result before passing it on.

**Line 3 passes the wrong ID.** `ack` takes the work ID first, as `ack(workID, { ...params })`, and posts to /v1/environments/{environment_id}/work/{work_id}/ack. The same applies to `retrieve` (GET /v1/environments/{environment_id}/work/{work_id}), `update` (POST on that path) and `stop` (POST /v1/environments/{environment_id}/work/{work_id}/stop). All four return `BetaSelfHostedWork`.

**Line 4 repeats the mistake.** The signature is `heartbeat(workID, { ...params })`, posting to /v1/environments/{environment_id}/work/{work_id}/heartbeat. Its return type differs from the others: `BetaSelfHostedWorkHeartbeatResponse`.

```ts
const work = await client.beta.environments.work.poll(environmentID, { ...params });
if (work !== null) {
  handle(work);
  await client.beta.environments.work.ack(workID, { ...params });
  await client.beta.environments.work.heartbeat(workID, { ...params });
}
```

**Suggestion for visibility.** Two more methods join `poll` in taking the environment ID first. `list(environmentID, { ...params })` calls GET /v1/environments/{environment_id}/work and returns `BetaSelfHostedWorksPageCursor`. `stats(environmentID, { ...params })` calls GET /v1/environments/{environment_id}/work/stats and returns `BetaSelfHostedWorkQueueStats`.